Whether an agent saves the results its tools return is worth verifying before that agent moves to `claude-opus-5-6` through the Messages API. The check matters for agents that rely on context editing. Teams coming from Claude Opus 5.5, 5, 4.8, 4.7, 4.6, 4.5 or 4.1, or from Claude Sonnet 5.5 or Claude Sonnet 5, will find it among their Claude Opus 5.6 migration steps.